**Accepted risk vocabulary in messages and confirmations**

For an accepted risk on an automatic control or an information-only control, the Security posture page in claude.ai uses different terms. Its comment-related refusal messages say "accepted risk" where they would otherwise say "attestation," and "reason" where they would say "comment." The confirmation shown before clearing likewise says "reason" at the point where it mentions the comment.